A finance controller has been burned by a spreadsheet whose broken cell sat unnoticed on a second tab. Before trusting an automated check on valuation files, he asks how much of the workbook it covers and which faults it catches.

The dcf-model skill in Anthropic's anthropics/financial-services repository relies on the `recalc.py` script from the `xlsx` skill. The script recalculates all formulas in all sheets using LibreOffice, so both the DCF sheet and the WACC sheet of a discounted cash flow model are covered. It then scans every cell for seven Excel errors: #REF!, #DIV/0!, #VALUE!, #NAME?, #NULL!, #NUM! and #N/A. It returns detailed JSON with error locations and counts.

It is run with the file path and a timeout in seconds:

```bash
python recalc.py AAPL_DCF_Model_2025-10-12.xlsx 30
```